**I've always written my own summarizer for when a conversation gets too long for the context window. Is that still the only way on the Claude API?**

It isn't. The Claude API offers compaction, which is intended for conversations likely to reach or exceed the context window limit. With compaction, earlier context is summarized into a compaction block, and the summarizing happens server-side, not in code that you run. Reach for it when the length of a conversation is the concern. If your concern is instead that old tool results and completed thinking are cluttering the transcript, context editing is the closer fit, because it clears that material without writing a summary.